**Headers for Get Claude Code Managed Settings Configuration: which ones are required?**

Of the two Anthropic headers on `GET /v1/organizations/claude_code/managed_settings/configuration`, only `anthropic-beta` is mandatory. It takes an array of beta values, and `ce-claude-code-managed-settings-2026-10-06` must be among them, because the endpoint is in beta; leaving it out gets you a `404`. The `anthropic-version` header is an optional string, for example `2026-10-21`. You still have to authenticate with an organization-level Admin API key that has the `read:claude_code_managed_settings` scope, and the Claude Code Managed Settings API serves Claude Enterprise organizations only.